**A conversation the week a classic project was upgraded**

Priya maintains the job that sets project tags, the cost labels that her Claude Enterprise organization puts on claude.ai projects through the Admin API beta (`ce-project-tags-2026-10-09`). Tomás runs the research team.

**Tomás:** We upgraded Market analysis from a classic project to the new projects experience. Does your job need to know?

**Priya:** It does. After an upgrade, new work runs in the upgraded project, and that project has its own ID. My table holds only the old `claude_proj_` ID.

**Tomás:** How do I find the new one?

**Priya:** A project in the new experience is one ongoing conversation where Claude coordinates related work, and its ID starts with `chan_`. You can open the project, so you can copy it from the claude.ai URL. Take what comes after `/project/` and stop at the question mark if there is one.

**Tomás:** Is there a separate call for that kind of ID?

**Priya:** No, it goes where the `claude_proj_` ID went. In the Python SDK, which sends the beta header for me:

```python
import anthropic

client = anthropic.Anthropic()

project_id = "chan_..."  # copied from the project's claude.ai URL
client.beta.organization.apps.projects.tags.update(
    project_id,
    tags={"cost_code": "CC-4410", "team": "research"},
)
```

**Tomás:** Can it wait until Friday?

**Priya:** Send it today. A tag counts in reports only from the time it's set, so the tags should be on a project before work starts there.

**Tomás:** Then all my team's usage lands under `CC-4410`.

**Priya:** Only usage inside the project, and only in some Claude products. Usage that has no project isn't covered by a project's tags.